**How to write the utility-script entry in an Agent Skill's instructions**

Agent Skills let you package instructions for Claude together with scripts. These steps produce a clear entry for one such script, using a Python tool that inspects PDF forms.

1. **Name the script and give its purpose in one line.** For example, `analyze_form.py` extracts all form fields from a PDF.
2. **Make the intended use unmistakable.** "Run `analyze_form.py` to extract fields" asks for execution, the usual case and the more reliable, efficient one for most utilities. "See `analyze_form.py` for the field extraction algorithm" asks for the file to be read, which suits complex logic.
3. **Give the exact bash command.**
4. **Write every path with forward slashes.** Use `scripts/analyze_form.py` and `reference/guide.md`, never a form like `reference\guide.md`, even on Windows. Backslash paths cause errors on Unix systems, while forward slashes work everywhere.
5. **Show the output format.**

The finished entry:

````markdown
**analyze_form.py**: Extract all form fields from PDF

```bash
python scripts/analyze_form.py input.pdf > fields.json
```

Output format:
```json
{
  "field_name": {"type": "text", "x": 100, "y": 200},
  "signature": {"type": "sig", "x": 150, "y": 500}
}
```
````

Apply similar directness when the instructions recommend a library. Several approaches should be offered only when necessary, because a list such as "pypdf, or pdfplumber, or PyMuPDF, or pdf2image" is confusing. Name one default plus an escape hatch, meaning an alternative for a specific exception: pdfplumber for text extraction, and pdf2image with pytesseract for scanned PDFs that require OCR.